**Waiting for a Claude Message Batch in Python**

*Simplest way to make a Python script wait until a Message Batch completes?*

Write a polling loop, meaning a loop that asks for the batch's status at intervals. In the Claude Message Batches API, processing is over when `processing_status` equals `ended`, so retrieve the batch, break on that value, and otherwise sleep before asking again:

```python
import time

client = anthropic.Anthropic()

MESSAGE_BATCH_ID = "msgbatch_01HkcTjaV5uDC8jWR4ZsDV8d"

message_batch = None
while True:
    message_batch = client.messages.batches.retrieve(MESSAGE_BATCH_ID)
    if message_batch.processing_status == "ended":
        break

    print(f"Batch {MESSAGE_BATCH_ID} is still processing...")
    time.sleep(60)
print(message_batch)
```

The `time.sleep(60)` call spaces the checks 60 seconds apart. Set `MESSAGE_BATCH_ID` to the `id` that you received when the batch was created.